Sorting a failed test by its symptom shows which approval gate an Agent Skill missed. Missing data or formatting errors in a report fall under output quality. Skipped validation steps or wrong libraries on Claude's part fall under instruction following. Triggers stolen from existing Skills by an overly broad description indicate coexistence. A reference to a file absent from the Skill's directory indicates isolation behavior. Activation at any mention of a spreadsheet, when the user only wants to talk about data, indicates triggering accuracy.